**`agent-memory-2026-07-22` on every memory store request**

`agent-memory-2026-07-22` is the beta name that the Claude API requires on each request to `/v1/memory_stores` and its sub-resources.

```http
anthropic-beta: agent-memory-2026-07-22
```

On those endpoints it replaces `managed-agents-2026-04-01`, the Claude Managed Agents beta, and a request that sends the two together returns a `400` error. The Claude SDK chooses the correct header for each endpoint automatically. Claude Managed Agents for Amazon Bedrock is an exception, as its memory store endpoints take `managed-agents-2026-04-01`.